**Image coordinates in the Claude API**

Image coordinates that Claude returns, such as bounding boxes, click points and the locations of UI elements, are pixel positions measured from an origin at the top left. They refer to the image that Claude processes, which is the submitted image after any resize. This holds for Claude 4.7 and later models and for all other Claude models, although the two groups have different size limits. If a 1920x1080 screenshot was downscaled to 1456x819, the returned x and y values describe points on the 1456x819 version.